A competitor comparison in a pitch deck can be checked with a few questions. Are all competitors from the underlying data represented? Were features compared on consistent criteria? Do the financial figures cover the same or comparable time periods? Are the ✓/× marks used consistently and accurately? These checks belong to the competitive landscape guidance in the content mapping reference, `slide-templates.md`, which ships with the pitch-deck skill of the Pitch Agent plugin in Anthropic's anthropics/financial-services GitHub repository.